The Auth row of the `build-mcp-app` skill's directory checklist (`directory-checklist.md`, in the `mcp-server-dev` plugin) names the authentication options that a remote MCP app may use when it is submitted to the Claude connector directory. The first is OAuth, through either the DCR or the CIMD flow. The second is `none`, meaning authless. Static bearer tokens are not accepted: the checklist calls them "private-deploy only" and says that they block listing.